The Code Review review level, which sets how thorough Claude's reviews of GitHub pull requests are, is chosen for the organization by an Owner or Claude Ship admin. They pick one of Quick, Standard, or Deep and can override it for individual repositories, for example with Quick for a routine codebase and Deep for a critical one. Code Review is available on Team and Enterprise plans.